**How long does a Managed Agents session transcript stick around after the run finishes? I figured it gets discarded automatically.**

It isn't discarded automatically. A Claude Managed Agents session is a stateful resource, and its transcript persists until you delete it. What resets is the agent's working context: by default, each new session starts fresh, which is why memory stores (a beta feature) exist to carry preferences, conventions and domain context from one session to the next.

On the data handling side, memory stores are not eligible for zero data retention (ZDR). A single exception applies, and it covers self-hosted Managed Agents under Legacy ZDR. Outside that case, treat the feature as not ZDR eligible, and delete transcripts yourself when you no longer want them kept.